**Usage credits and consumption-based Enterprise usage in Claude**

Usage credits are a way to get more Claude usage on a paid plan. They can be purchased on paid plans including Pro, Max, Ultra, Team and seat-based Enterprise. A usage-based Enterprise plan follows a different model: there, the organization's usage is based on consumption. Which route applies therefore depends on the plan, and for Enterprise it depends on whether the plan is seat-based or usage-based.